Anyone hoping to read an agent's thinking text from live previews in Claude Managed Agents (beta) will not find it there. Both ends of a thinking preview are signals: the opening `event_start` says that a thinking block is underway, and the buffered event that closes it reports progress with no thinking content inside. Between them come no `event_delta` text fragments. This is the behavior a connection gets by passing `agent.thinking` in the `event_deltas[]` query parameter.